**When a repository's sandbox entries have no effect**

A sandbox entry in a repository's Claude Code settings files can be ignored even though Claude Code normally merges sandbox lists across files. Two conditions can cause this. One is that managed settings or the `--settings` flag turn off unsandboxed retries by setting `allowUnsandboxedCommands` to `false`. The other is that allowed domains are locked to managed entries, which happens when `allowManagedDomainsOnly` is `true`. Either can make Claude Code ignore some repository entries.